Claude Models on Google Cloud, in both its Anthropic managed and Google managed forms, and Microsoft Foundry (hosted on Anthropic) match the Claude API in their support for async tools. Async tools let an application answer a slow Messages API tool call at once and send the result later. All of these platforms cover the same 14 models: Claude Fable 5.2, 5.1, and 5; Claude Mythos 5.2, 5.1, and 5; Claude Opus 5.6, 5.5, 5, and 4.8; Claude Sonnet 5.6, 5.5, and 5; and Claude Haiku 5.5.